**Can I chain several steps in one prompt with the JFrog plugin for Claude Code? I believe it handles that.**

You're right. The JFrog plugin's listing says you can orchestrate multi-step workflows, and it gives this prompt as its example:

"Show me available repositories, download package-name from repo-name, and check it for vulnerabilities."

That single request contains three steps: listing the available repositories, downloading a package from one of them, and checking the package for vulnerabilities. Replace `package-name` and `repo-name` with your own package and repository. As with any request to the plugin, you write it to Claude Code in natural language after the plugin is installed and authenticated.